**Why a hostile MCP server cannot take over your terminal during testing**

A malicious MCP server might hide terminal escape sequences in a tool name, a description, a result, a resource or an error message, hoping that your terminal acts on them. When you test with version 2 of the MCP Inspector, those control characters are printed as readable escapes and the terminal does not execute them. The protection is built into each Inspector client that writes to a terminal: the CLI, the TUI (its terminal user interface) and the `mcpdo` command.